An operations engineer is asked who triggered a suspicious model call six weeks ago. She cannot say: the logs show only a shared service account, and they are deleted after a month. Her company runs a Constrained Offering approved through Anthropic's Cyber Verification Program.

The misuse monitoring requirement in the Anthropic Cyber Defender Program Requirements (version 1.0, effective November 16, 2026) addresses both gaps. Each invocation of a Program Model must be logged in a way that is attributable to the relevant Approved End Customer and to the individual user. Recording only the client organization is not enough. The logs must be retained for at least 90 days. Storing them is also only part of the duty, because the company must continuously monitor the Constrained Offering for misuse. She adds customer and user attribution to each log entry, extends retention to at least 90 days and sets up continuous monitoring.